**One to two and a half hours, and many tokens**

One to two and a half hours is how long a run can last, and token use is heavy. For those two reasons, nothing begins until the user has agreed to the cost. Someone who already accepts it can say so in the request itself, with wording such as "run an attack surface analysis; I understand it takes long and uses a lot of tokens", and that counts as the confirmation. This is how the Claude Security plugin for Claude Code gates its attack surface analysis.